The spend cap on risk detection, called the daily limit, is a stopping rule in self-hosted Claude Managed Agents. Risk detection runs checks that review agent sessions, and each review is a call to Claude Haiku 5.5. When the day's spend on those checks reaches $2,000 USD, the checks stop. The amount that counts toward the cap is calculated at list prices.